**Uses for `claude -p --cloud <session-id>`**

In Claude Code, `claude -p` with `--cloud <session-id>` queues one message into a running cloud session and exits without waiting for a reply.

```bash
claude -p "your message" --cloud <session-id>
```

It suits three situations: steering a long-running session, queuing the next step while the current one is still finishing, and sending follow-ups from a CI script. The machine running the command must be logged in with `claude auth login`.